`usage.fallback_credit` is the field that tells you whether a fallback credit applied. Fallback credit, a beta feature of the Claude Messages API, lowers the cost of retrying a refused request on another model when the retry carries the token from the refusal. Read the field on the retry's response. A credit that went through has a `status` object whose `type` is `redeemed`, as in this excerpt:

```json
{
  "usage": {
    "fallback_credit": { "status": { "type": "redeemed" } }
  }
}
```